The Ubersuggest plugin for Claude requires a user to connect an Ubersuggest account before getting started. Once the account is connected, the data available through the plugin follows the limits of that user's Ubersuggest plan. The plugin's Claude marketplace listing also names two actions that the connector never takes: it never deletes projects, and it never publishes anything on the user's behalf.